**`historyLength` in the chat loop of the TypeScript MCP client**

`historyLength` is the variable in which the chat loop of the TypeScript "Build an MCP client" tutorial (Model Context Protocol docs, 2026-07-28) saves the size of the conversation just before a query is processed. If `processQuery`, the method that sends the query to Claude, throws an error, the loop sets `this.messages.length` back to that size. The failed query is dropped, and a follow-up doesn't send it again.

```typescript
const historyLength = this.messages.length;
try {
  const response = await this.processQuery(message);
  console.log("\n" + response);
} catch (e) {
  this.messages.length = historyLength;
}
```